**Denied prompts in the Activity Feed**

The compliance Activity Feed of a Claude Enterprise organization can contain records of prompts that were denied before inference ran. Such a denial comes from the organization's AI security server, which receives signed requests and rules allow or deny on each governed prompt from Claude Code, Cowork and claude.ai while the prompt waits. How failures are handled is up to the organization's configuration. The feature behind this, released in beta on August 5, 2026, is Inference hooks.